`anthropic_beta_memories` is a data source in the Anthropic Terraform provider, which is published under the source address `anthropics/anthropic` and is in public beta. It lists the memories held in a memory store. The data source has a single required argument, `memory_store_id`, a string containing the ID of the store to list from. Store IDs take the form `memstore_...`.

```hcl
data "anthropic_beta_memories" "example" {
  memory_store_id = "memstore_..."
}
```